An engineer building a sports-coaching tool wants to pull each video frame from a live call, send computer-generated footage back into the call, and keep a recording afterward. He needs to know whether one Windows library handles all of that.

According to the `video-sdk/windows` skill in the Zoom plugin for Claude, the Zoom Video SDK for Windows is a C++ library that covers these needs. It lets an application join and leave video sessions. Raw data access captures unprocessed media: video frames in YUV420 format and audio as PCM. Raw data injection works in the other direction, sending custom audio and video into a session. For sharing, an app can share a screen or inject its own custom share source. Cloud recording saves sessions to the Zoom cloud. His frame capture, generated footage and recording map to raw capture, injection and cloud recording.